Brave (AppleScript), the extension that lets Claude control Brave Browser, comes with a disclaimer on its Claude marketplace listing. The listing states that the extension is not affiliated with Brave Software, Inc., and also that the company does not endorse it. The extension works with Brave Browser through Brave's AppleScript API.